Something incompatible turned up in a minor release of Anthropic's Python client for the Claude API, and you want to know whether the versioning policy allows it. Ask three questions. Does the change touch static types only, with runtime behavior still working? Does it alter internals that are technically public yet not intended or documented for external use? Is it a change not expected to affect the vast majority of users in practice? A yes to any of them matches one of the three SemVer exceptions of the Anthropic Python SDK.